A startup's operations manager, Tomás, is comparing Claude subscriptions. The engineers have asked for agents that review their GitHub pull requests, fix failing checks, and track sign-offs, and he wants to know which plan the company needs before buying.

What the engineers describe is Claude Ship, whose three agents are Code Review, PR Steward, and Claude Approvals. It is for organizations on the Team and Enterprise plans, so Tomás should choose one of those two. Code Review is generally available, while PR Steward and Claude Approvals are in public beta.

Two more points affect his decision. The agents aren't available to organizations that have Zero Data Retention enabled, the HIPAA configuration applied, or customer-managed encryption keys. Each agent is also billed on token usage through the organization's usage credits, separately from the usage included in the plan.